Claude in Chrome changed how browser actions are approved when it reached general availability. Anthropic said that Claude "can now take actions on its own in the browser instead of needing approval for each one." Those actions are still checked: a safety classifier validates each action before it is performed, so the check comes ahead of the action taking effect.